**Q: If a free-text field in my eval is assigned to an LLM judge, every case for that field has to go through the judge, right? Even when the correct output is empty?**

Not those cases. When the expected answer is `null`, JSON's empty value, code can grade it with an exact match.

Claude Academy's Introduction to Evals course shows this with Meridian, a fictional engineering consultancy whose prompt extracts a `top_risk` sentence from monthly project reports. That field normally goes to the LLM judge, a second model that decides whether an answer is right, because a risk can be put into words many ways. When a report names no risk, the expected `top_risk` is `null`, and there is no wording left to interpret.